Every environment for a music-lesson scheduling assistant is built by an automated pipeline, and its maintainer dislikes the one manual step left: hooking up the company's bucket by hand. On Claude Platform, customer-owned storage under Enterprise Frontier Safeguards (EFS, in beta) keeps workspace data in a bucket in the customer's own cloud account, and there are two ways to set it up. One is to create the bucket, its key, and its roles, then connect them in the Claude Console. The other uses the Admin API to register the bucket, activate it, and attach it. The Admin API suits the pipeline, with one limit: the setup file still comes from the Claude Console, so someone has to get it there.